# Configuration review: a proposed key list for the Admin Console

A teammate plans to manage Claude Desktop on 3P (third-party) through the Admin Console and submits this list of managed-configuration keys:

```text
enforceConsoleSignInOrgList
disableDesktopLocalSessions
disableWslSessions
codeModeWithSandboxEnabled
sshHostAllowlist
sshHostProgramsPreinstalled
coworkVmDiskSizeGB
```

The review checks each key for the "Admin Console" badge, which marks keys that also work with that deployment type.

**Line 1.** `enforceConsoleSignInOrgList` is the Connection key called "Enforce Required organization for Claude Console sign-in". It has no badge.

**Lines 2 to 4.** Of these Capabilities keys, only `disableDesktopLocalSessions` (Disable local Code sessions) is badged. `disableWslSessions` (Block WSL sessions) and `codeModeWithSandboxEnabled` (Allow Code Mode where the sandbox is required) are not. If the list grows, `iosSimulatorEnabled` (Allow the iOS Simulator) and `claudeCodeProcessWrapperEnabled` (Use Claude Code's corporate launcher) are badged.

**Lines 5 and 6.** `sshHostAllowlist` (SSH host allowlist) passes, as would its fellow Capabilities keys `sshConfigs` (SSH connections), `sshClientPath` (SSH client program), `sshTransport` (SSH connection engine), `sshHostSandboxUnavailable` (When the sandbox cannot start on an SSH host) and `remoteFileDownloads` (SSH and WSL file downloads). `sshHostProgramsPreinstalled` (Use preinstalled programs on SSH hosts) has no badge.

**Line 7.** This is the name used before version 19.28495.0 for `workspaceVmDiskSizeGB` (Workspace VM disk size). In the same way, `allowedEgressHosts` (Allowed egress hosts) was `coworkEgressAllowedHosts` before that version. Both are badged Capabilities keys.

**Request.** Move the four unbadged keys to an MDM profile, the local configuration file or a bootstrap server, after checking their entries for labels that say otherwise.